`installed_plugins.json` holds Claude Code's plugin install records. On Windows it can contain two records of one plugin for the same project folder, each spelling the folder's path differently. A single `claude plugin uninstall` at project or local scope removes one of them and reports success, so `claude plugin list` or `/plugin` still shows the plugin. To check for this case, run:

```shell
claude plugin list --json
```

The leftover row's `projectPath` differs from the folder where you ran the uninstall, such as `c:\work\app` for `C:\work\app`.